**Basic authentication on a Claude custom connector**

Basic authentication for a custom connector (a remote MCP server added to Claude by URL) is configured through the `Authorization` request header. Enter `Basic ` followed by the base64-encoded credentials as the header's value, because Claude adds no scheme under **Request headers**. Where the **Add custom connector** dialog shows **Send as**, select **Authorization (no prefix)** for Basic.